**If I pass chat tags as JSON through the `ant` CLI, they travel outside the URL, right?**

They don't. For the Claude usage and cost endpoints (beta, header `analytics-usage-cost-2026-08-24`), the SDK and the `ant` CLI still place the filter's keys and values in the URL, where they can appear in request logs.

The filter goes in `tags` (cli: `--tags`; csharp, go: `Tags`), with each key and its values nested under `claude_apps` (java, php: `claudeApps`; csharp, go: `ClaudeApps`):

```json
{"claude_apps": {"cost_code": ["CC-4410"]}}
```

The project tag rules for keys and values hold here too. Values are case-sensitive and keys aren't, values for one key combine with OR, different keys combine with AND, and a request can filter by up to 20 tag values in total.